**Worked example: completing a second prompt argument over MCP**

Suppose a user is filling in a prompt named `code_review` in a Model Context Protocol (MCP) client that speaks version 2026-07-28. The `language` argument is already settled as `python`, and the user has typed `fla` into the `framework` argument. The client wants suggestions that take the chosen language into account.

The tool for this is the optional `context` parameter of `completion/complete`. Its `arguments` field, itself optional, maps string keys to string values and holds previously resolved variables in a URI template or prompt. The client puts `language` there and puts `framework` in `argument`. The required `_meta` goes in as well:

```json
{
  "_meta": {
    "io.modelcontextprotocol/protocolVersion": "2026-07-28",
    "io.modelcontextprotocol/clientInfo": {
      "name": "ExampleClient",
      "version": "1.0.0"
    },
    "io.modelcontextprotocol/clientCapabilities": {}
  },
  "ref": { "type": "ref/prompt", "name": "code_review" },
  "argument": { "name": "framework", "value": "fla" },
  "context": { "arguments": { "language": "python" } }
}
```

When the request succeeds, the server answers with a `CompleteResultResponse`. That type has three required fields: `jsonrpc: "2.0"`, an `id` of type `RequestId`, and `result`, which is a `CompleteResult`. A response offering a single value looks like this:

```json
{
  "jsonrpc": "2.0",
  "id": "completion-example",
  "result": {
    "resultType": "complete",
    "completion": {
      "values": ["flask"],
      "total": 1,
      "hasMore": false
    }
  }
}
```

The client reads `flask` from `result.completion.values`. A `total` of 1 gives the number of options available, and `hasMore: false` indicates that none exist beyond those in the response.